One score moved and another did not when a forced-reasoning ritual was ablated from a Claude prompt, that is, when the prompt was evaluated with and without it. The shift appeared in the partial-credit diagnostic, while the held quality gate came out exactly equal for both versions. Calling the variants equivalent is true of the gate and untrue of the diagnostic. This is the sense in which "tied" is metric-relative: the word applies to the measure on which equality was observed.